**Q: I figured two Confluence pages could share a title as long as they sit under different parent pages. True?**

No. Confluence page titles are unique per space, so the parent page is not what scopes them. According to the confluence-api skill's reference in Anthropic's claude-tag-plugins repository, creating a page with a title that already exists in the space returns a `400` with the message "A page with this title already exists".

If a call to `POST /api/v2/pages` on Confluence Cloud fails this way, pick a different title or update the existing page. You can look for the existing page with `GET /api/v2/spaces/{spaceId}/pages`, which accepts a `title` parameter.